The percentiles p50, p90 and p99 identify which Claude requests a latency effort targets. p50 is the typical case, the middle request: half are faster and half are slower. p90 is the slow case, the slowest 1 in 10. p99 is the slowest case, the slowest 1 in 100, and needs many tasks to measure reliably. The `/claude-api latency-optimize` workflow presents them as the options "Typical, p50" (the default), "Slow, p90" and "Slowest, p99".